REFERENCE.md is a companion file to SKILL.md in Anthropic's pdf skill, which is kept in the anthropics/skills repository on GitHub. The Next Steps list at the end of SKILL.md sends Claude to REFERENCE.md for three things: advanced pypdfium2 usage, JavaScript libraries such as pdf-lib, and troubleshooting guides. Form filling is pointed elsewhere, to FORMS.md.